An engineer at a ferry-timetable app is building an evaluation of a coding agent that asks a second model for guidance. His spreadsheet has one column, "advice given," and assumes that every request for help gets an answer.

In an advisor pairing, where an executor model consults an advisor model, some consultations do not complete. Anthropic saw this on September 19 to 20, 2026, when a Claude Opus 5.5 executor at `high` effort ran with the released Claude Fable 5.1 as advisor on its internal agentic-coding benchmark. The executor requested 1.39 consultations per attempt and received 1.35.

Anthropic treated two failure types differently. The 279 attempts in which the advisor was turned away under load were re-run. Attempts whose consults timed out stayed in the results, so the reported 90.1% includes them. His evaluation needs separate counts for requested and received consultations, plus a stated rule for each failure type.